**People keep clicking "Request more usage" in claude.ai. Is there a way to pull those into a script, ideally just the ones nobody has handled yet?**

Yes. Each click creates a spend limit increase request, and the Spend Limits API for Claude Enterprise lists them at `GET /v1/organizations/spend_limit_increase_requests`, newest first. Narrow the results with `status[]`, whose values are `pending`, `approved` and `denied`, or with `actor_ids[]`. Unhandled requests are the `pending` ones. Using the Python SDK:

```python
client = anthropic.Anthropic()

increase_requests = client.beta.organization.spend_limits.increase_requests.list(
    status=["pending"], limit=50
)

for increase_request in increase_requests:
    print(f"{increase_request.id}: {increase_request.status}")
```

Authenticate with an Enterprise Admin API key that includes the `read:spend_limits` scope. In raw HTTP requests, repeat the bracketed parameter name once for each value.